**Four mistaken beliefs about `org:billing_attribution`**

Linked billing (Claude Platform OAuth, in beta) lets a product charge Claude usage to each customer's own Claude organization. OAuth apps older than the `billing:attribution` scope can still have the deprecated scope `org:billing_attribution`. The beliefs below sound reasonable, and each one is wrong.

**"Deprecated means these customers are no longer billable."** They remain billable. The app bills a customer who approved only this scope as its operator service account, the identity of the app's back end. That continues until the customer's connection ends or until the app turns off operator-only authentication.

**"We can remove the scope now and restore it if something breaks."** There is no restore. After `org:billing_attribution` is removed on the **Permissions** tab of the app in the Claude Console, it can't be added again.

**"Asking for the old and new scopes together is the safe way to cover both."** That request never reaches an approval. A pushed authorization request, which the app sends to `auth.claude.com` with the scopes it wants, is refused with `invalid_scope` if it pairs the deprecated scope with `billing:attribution`. Pairing it with `offline_access` gets the same error. Whenever the deprecated scope is requested, nothing else may accompany it.

**"A clean migration starts by unlinking the customer."** Leave the link in place. To move someone to `billing:attribution offline_access`, send them through the approval that they completed when they first linked, and reuse their existing user profile. Linked billing calls this *approving again*, and it involves no unlink step.